Context editing is a Claude API beta feature, and its beta header is `context-management-2025-06-27`. In the Anthropic TypeScript SDK, the header goes into the `betas` array of a `client.beta.messages.create()` call, next to the usual `model`, `max_tokens` and `messages` fields. The example below sends such a request to `claude-opus-5-6`:

```typescript
const client = new Anthropic();
const response = await client.beta.messages.create({
  model: "claude-opus-5-6",
  max_tokens: 1024,
  messages: [{ role: "user", content: "List three sorting algorithms." }],
  betas: ["context-management-2025-06-27"]
});
```